Roofing crews using a job-scheduling app keep asking its Claude-based assistant whether it is too cold to work at a site. The developer has access to a weather service and wants a known-good pattern for offering it to Claude.

A user-defined tool in the Claude API fits, and a typical definition reads:

```json
{
  "name": "get_weather",
  "description": "Get current weather for a location",
  "input_schema": {
    "type": "object",
    "properties": {
      "location": {
        "type": "string",
        "description": "City and state, e.g., San Francisco, CA"
      },
      "unit": {
        "type": "string",
        "enum": ["celsius", "fahrenheit"],
        "description": "Temperature unit"
      }
    },
    "required": ["location"]
  }
}
```

The `input_schema` is a JSON Schema object with two string properties. Only `location` appears in `required`, so `unit` is optional, and its `enum` names the two values it can take. Each property carries its own description.